"Find out what you have to disclose" is lesson 21 of AI Fluency for Scientists (beta), a Claude Academy course, and it takes 3 minutes. It explains that many journals, funders and institutions now have rules on AI use. Those rules cover what must be disclosed, who counts as an author, and whether AI may be used when reviewing other people's work. They differ from one body to the next, and they change.